**`client.beta.messages.stream` with the refusal-fallback middleware**

`client.beta.messages.stream` works with `BetaRefusalFallbackMiddleware` in the Anthropic Python SDK when it is entered in the same `with` statement as the `BetaFallbackState`, the object that records the accepting model. If Claude Fable 5 refuses, the middleware splices the events of the fallback model, here Opus 4.8, onto the stream that is already open. The `model` of `stream.get_final_message()` identifies the model that served the turn.

```python
from anthropic import Anthropic, BetaFallbackState, BetaRefusalFallbackMiddleware

client = Anthropic(middleware=[BetaRefusalFallbackMiddleware([{"model": "claude-opus-4-8"}])])
state = BetaFallbackState()

with (
    state,
    client.beta.messages.stream(
        model="claude-fable-5",
        max_tokens=1024,
        messages=[{"role": "user", "content": "Hello, Claude"}],
    ) as stream,
):
    final = stream.get_final_message()
print(f"served by: {final.model}")
```